Hana processes vendor paperwork for a construction firm. Her agent fills PDF forms in a single pass, and she often finds a required box empty or a value aimed at a field that does not exist.

An Agent Skill built on plan-validate-execute fits, because the agent writes a structured plan and has it checked before touching the form. The steps in `SKILL.md`, the skill's instruction file, are:

```markdown
1. Extract form fields: `python scripts/analyze_form.py input.pdf` → `form_fields.json`
2. Create `field_values.json` mapping each field name to its intended value
3. Validate: `python scripts/validate_fields.py form_fields.json field_values.json`
4. If validation fails, revise `field_values.json` and re-validate
5. Fill the form: `python scripts/fill_form.py input.pdf field_values.json output.pdf`
```

`form_fields.json` lists every field name, its type, and whether it is required. `field_values.json` is the plan. The agent produces `output.pdf` only in the final step, after validation.